**Q: For agent identity on self-hosted Claude Managed Agents, I planned to use my server's own address as the issuer URL, since it signs the tokens. Any problem?**

Yes, that address won't work. The issuer URL is where you publish your public keys and where receivers (MCP servers or gateways) fetch them to check agents' tokens. The Managed Agents server doesn't serve the keys at the paths that receivers fetch, so the keys need a different home. A static web host is enough.

The URL has to use `https://`, contain no path, and end without a trailing slash. Pick a hostname that you can keep. For example, `https://agents.example.com` has the right form, while `https://agents.example.com/` and `https://example.com/keys` do not.